Leadership at a multi-state hospitality group wants a remote work policy. Their employment lawyer also has an overtime question from a manager and a set of proposed edits to the employee handbook.

Three skills in the Employment Counsel Plugin (`employment-legal`), from Anthropic's anthropics/claude-for-legal repository, match these jobs. Two of them take an argument:

```
/employment-legal:policy-drafting [topic]
/employment-legal:wage-hour-qa [question]
```

The lawyer replaces `[topic]` with the policy subject, and `policy-drafting` drafts a policy with state supplements where needed. She puts the overtime question in place of `[question]`, and `wage-hour-qa` answers it with jurisdiction awareness. That skill also takes general employment questions.

For the edits, the handbook-updates skill diffs the proposed changes against the current handbook, meaning it compares the two, and flags the impact on state supplements. All three outputs are drafts for attorney review.